To show whether Claude Platform's Compliance API is available, a shipping conglomerate's status widget pings one endpoint and paints the whole service green or red. Is a single probe enough?

Normally it is. While the Compliance API is off, every endpoint returns the same 400 `invalid_request_error`, reading "Compliance API is not enabled for this organization", until the API is enabled.

There is one exception. A linked Claude Console organization with Enterprise Frontier Safeguards keeps a specific set of endpoints working while its parent organization's Compliance API is off. For a key from such an organization, a successful probe of one of those endpoints does not prove that the parent's API is on, and it says nothing about endpoints outside that set.

The widget should therefore probe the endpoints that the app really depends on. Where the not-enabled message appears, enable the Compliance API and resend.